**`ant` CLI 2.18.0: the fix for `async_tools` misreads**

CLI version 2.18.0 and later of `ant` stops `ant apply` from refusing Claude API deployments because of `async_tools`, a field in the deployment response that some older versions mistook for an edit. Starting with this version, the command refuses any deployment paused or unpaused since its last apply, even when the server did the pausing after a failed run. Handle each such refusal separately: verify that nobody changed your resources, then add `--force` to that single apply and no others.